The owner of a call-center product likes the answers that Opus 5.5 gives through the Claude API, but callers hang up while waiting. She asks whether she has to move to a smaller model. Fast mode, a lever that speeds up output, is the option to test first if she wants to stay on Opus 5.5.

In the Claude Cookbook's latency optimization guide (November 2, 2026), fast mode was much faster on Opus 5.5 but twice the price. Opus 5.5 at standard speed was left out of the final test as too slow for either example product, the phone line or the chat agent. With fast mode at high effort, Opus 5.5 scored 100.0% correct on that eval, with a p90 first token of 0.73s at $0.0804 per task. Latency changes with service conditions, so she should measure it on her own tasks against Sonnet 5.5 and Haiku 5.5.